An IT support technician at a design school keeps a simple list of what each add-on for Claude contains. A lecturer has asked about one that builds presentations, and the technician needs the exact names of its tools for the entry.

The add-on is SlidesGPT, a plugin in the Claude marketplace that generates presentations with AI and exports them to PowerPoint. Under the heading "Tools", its listing shows two entries:

```
create_slides
apply_theme
```

The technician copies both as written, in lowercase with an underscore between the words. The listing gives these tools by name only, with no parameters or individual descriptions. His entry therefore records that SlidesGPT provides two tools, `create_slides` and `apply_theme`, along with the address where they appear: https://claude.com/marketplace/plugins/slidesgpt.